"Some output produced while you were disconnected may be missing here." appears in a Claude Desktop SSH remote session when the app has reconnected but could not load the entire conversation. An app that was left open rejoins the running Claude Code engine on Linux and macOS hosts at reconnect. During the gap, each running engine's latest output is held on the host by the remote server, in a buffer of 16 MiB.